**`tool_schema_changed` covers more than schemas**

`tool_schema_changed` sounds specific to `input_schema`, but the Claude API uses it for two kinds of mid-conversation edit: a changed schema and a changed description. It appears as `pattern=tool_schema_changed` on a `prefix_binding_mismatch`, the finding raised when the preserved-thinking prefix check, on a model such as Claude Fable 5.1, sees that content ahead of a `thinking` block differs. Since the word is the same in both cases, it does not reveal which part of the tool definition was edited.